**Why the smoke test and the runner share a host**

Claude's replies in a CI smoke test of a self-hosted runner image are read from local files. A Stop hook on the runner writes them into `E2E_REPLY_DIR`, so the runner must start with the hook installed and that variable exported, and the test has to run on the same host. The CLI detects the repository from the git checkout it runs in, authenticates with a claude.ai account signed in by `claude auth login`, and has its JSON parsed by `jq`. Those are the machine requirements of Claude Code's example end-to-end script (v2.1.224 or later) for self-hosted environments, in public beta on Team and Enterprise plans.